Stable release, as the term is used in the Model Context Protocol (MCP) SDK tier requirements, means a published version that is explicitly marked as production-ready. The example given is version `1.0.0` or higher with no pre-release identifier such as `-alpha`, `-beta` or `-rc`. Tier 1 requires a stable release with clear versioning, Tier 2 requires at least one stable release, and Tier 3 does not require any.